Ravi wrote a log-search function for his company's AI support agent. One broad query returned an enormous block of text, and the agent had little room left to reason about it. He wants to redesign the function's output.

Anthropic's guide "Building Effective AI Agents" suggests considering several features in agent tools to prevent context exhaustion, which is when an agent's context window fills up: pagination, range selection, filtering and truncation, each with sensible defaults. It also suggests capping responses at manageable sizes, something like 25,000 tokens. The figure is offered as an approximate example of a manageable size. Ravi could return logs a page at a time, let the agent request a range or filter the entries, and truncate by default so a single response stays near that cap.